Four analysts on a finance team each ask Claude for help with the quarterly variance analysis, and each gets a reasonable result built in a different order. Their controller wants one method, applied the same way every quarter.

A custom Skill fits this need. Skills are folders of instructions, scripts, and resources that Claude loads for specialized tasks. Anthropic Skills come from Anthropic, while Custom Skills are created by a user or their organization for specialized workflows and domain-specific tasks. One can codify the team's variance analysis methodology so that Claude follows the same steps every time. Other examples include applying brand guidelines to presentations, structuring meeting notes in a specific format, or running through a compliance checklist.

The controller can build it by describing the method to Claude in a new chat. An uploaded custom Skill isn't visible to colleagues until it is shared.